# Code review: clearing a workspace override on Claude Platform on AWS

A teammate submitted this body for the Set Workspace Rate Limits endpoint, with the goal of removing a workspace's `tokens_per_day` override:

```json
{"limits": [
  {"type": "tokens_per_day", "value": 0},
  {"type": "requests_per_minute", "value": 50}
]}
```

**Zero does not clear an override.** Any integer from 0 to 9007199254740991 sets the override, so this request would store a limit of 0. Only `null` clears it and returns the workspace to the organization limit.

**The second item is unnecessary.** The author resent the current `requests_per_minute` value to preserve it. Types left out of `limits` keep their current value. The array takes 1 to 16 items, each with `type` and `value`, so a single item is valid.

**Confirm the path values.** `WORKSPACE_ID` must hold the workspace's ID, and `RATE_LIMIT_ID` must hold the `id` of the organization's rate-limit entry being overridden.

The corrected call uses the regional AWS host, SigV4 signing through curl's `--aws-sigv4` and `--user` options, and the `x-amz-security-token` and `anthropic-workspace-id` headers:

```bash
curl https://aws-external-anthropic.$AWS_REGION.api.aws/v1/organizations/workspaces/$WORKSPACE_ID/rate_limits/$RATE_LIMIT_ID \
    -H 'Content-Type: application/json' \
    -H 'anthropic-version: 2026-10-21' \
    --aws-sigv4 "aws:amz:$AWS_REGION:aws-external-anthropic" \
    --user "$AWS_ACCESS_KEY_ID:$AWS_SECRET_ACCESS_KEY" \
    -H "x-amz-security-token: $AWS_SESSION_TOKEN" \
    -H "anthropic-workspace-id: $ANTHROPIC_AWS_WORKSPACE_ID" \
    -d '{"limits": [{"type": "tokens_per_day", "value": null}]}'
```

Keeping `anthropic-version: 2026-10-21` is fine, though the endpoint treats that header as optional.